**Set by the organization, or set by nobody?**

A channel setting that neither the Slack channel nor its workspace defines has two possible origins. Your organization may have chosen it in claude.ai for everyone, or no level may set it at all, leaving the built-in value in place. The beta Claude Tag API, available to Claude Enterprise organizations only, separates these in the channel's `sources`: the built-in case appears as `default`, and the organization-wide case, known as Slack defaults, appears as `slack_default`.